Three weeks after launch, the engineer behind a restaurant reservation voice bot reads that `us-east5` and `us-central1` give Claude the lowest latency for Google Cloud KMS keys. Her key lives in another location, so she plans to create a second one and swap it in.

The swap isn't available. Once a customer-managed encryption key (CMEK) is attached to a Claude Platform workspace, that workspace keeps it permanently. You can't remove the key, and you can't replace it with a different one. Her current setup remains valid, since any Cloud KMS location is allowed, but choices such as location and protection level belong before the **Confirm** click that finishes the attachment.

On Claude Enterprise, the permanent step comes earlier and reaches further: adding the key binds it to the entire organization, with no removal and no replacement.